**Q: My claude.ai account has a skill called `deploy`, and my repo has `.claude/commands/deploy.md`. I expected the claude.ai skill to take priority, since skills beat command files. Which one does `/deploy` run?**

In the Claude Code terminal, `/deploy` runs your command file. A local skill does win over a same-named file in `.claude/commands/`, but a skill synced from your claude.ai account doesn't. When you type a shared `/<name>`, commands such as these run in place of the synced skill: a built-in command, a bundled skill, a skill at any local level, or a file in `.claude/commands/`. To run the synced skill, type `/` plus its full name, which `/skills` shows on the row labeled `claude.ai sync`.